A garden-supply catalog team has Claude write planting tips for 8,000 seed varieties in one bulk run, six weeks ahead of the print deadline. Their plan is to leave the output on Anthropic's side and download it when layout begins.

That plan misses the window. With the Message Batches API, Claude Platform's asynchronous route for Messages API requests, a batch's results are available for 29 days, and the count starts when the batch is created, not when it finishes. Six weeks is too late. The fix is to read the results once processing ends and keep a local copy. In the Python SDK:

```python
saved = {}
for result in client.messages.batches.results(message_batch.id):
    if result.result.type == "succeeded":
        saved[result.custom_id] = result.result.message
```

Here `custom_id` is the label given to each request at submission, and the team writes `saved` to its own storage.